**Enterprise customer on claude.ai. Do I head to the Claude Console for an admin key so I can manage workspaces and service accounts?**

No on both counts. A Claude Enterprise (claude.ai) organization calls the Admin API with an Enterprise Admin API key, and you create that key in claude.ai.

Coverage of the core Admin API resources is also narrower than for a Claude Console organization. Among members, invites, workspaces, workspace members, API keys, service accounts, federation issuers, federation rules and organization info, just three apply to Enterprise: members, invites and organization info (`/v1/organizations/me`). Enterprise organizations do get further APIs outside that core set, such as groups, the Spend Limits API and the beta Usage and Cost Analytics API.